Quick one-line answers are the whole point of a trivia-night scoring helper, so its builder tries to switch reasoning off on Claude Sonnet 5.5 with `thinking: {type: "disabled"}`. The Claude API answers with a 400 that begins `To turn thinking off on this model, send "thinking": {"type": "between_tools"} ...`.

Claude Sonnet 5.5 has its own way to turn thinking off, the `between_tools` type:

```json
{
  "thinking": {"type": "between_tools"},
  "output_config": {"effort": "medium"}
}
```

Three conditions come with it. Effort must be `high` or below, the `thinking` object carries no other field, and effort cannot be changed per message. If the helper cannot meet those conditions, the other option on Claude Sonnet 5.5 is to leave thinking on and run at a lower effort.